**Fast mode status by model after October 15, 2026**

Fast mode on the Claude API split into two states on October 15, 2026.

- **Claude Opus 5.5:** research preview ended and access no longer had to be requested. The `fast-mode-2026-02-01` beta header became optional, and requests that still include it keep working. The model received a default fast mode rate limit in the Start, Build, and Scale usage tiers.
- **Claude Opus 5 and Claude Opus 4.8:** research preview continued, so fast mode requests to these two models must keep carrying `fast-mode-2026-02-01`.